**Q: We finished splitting our domain across two identity providers. Can a child org go back to just-in-time provisioning now? We also have an org with JIT on that's about to join the parent.**

Neither is possible while the split is in place. As long as a domain of the Claude parent organization has more than one identity provider, an organization can't switch to just-in-time (JIT) provisioning, and an organization can't join the parent with JIT on. The provisioning modes that work with split domains are SCIM directory sync and invite-only provisioning, where admins add users by invitation.

To talk about split domains with JIT provisioning, contact your account team. Split domains are in beta for parent organizations enrolled in centralized management, on Enterprise plans and Claude Platform.